**How do I get a local CSV up to Anthropic so a Managed Agent can use it? I'm on Java.**

Upload it with the beta files client in the Anthropic Java SDK. Build a `FileUploadParams` (from `com.anthropic.models.beta.files`) with a `java.nio.file.Path`, and pass it to `client.beta().files().upload`:

```java
import com.anthropic.models.beta.files.FileUploadParams;
import java.nio.file.Path;

var file = client.beta().files().upload(FileUploadParams.builder()
    .file(Path.of("data.csv"))
    .build());
System.out.println("File ID: " + file.id());
```

Keep the value of `file.id()`. A Claude Managed Agents session refers to the uploaded file by that ID when you mount it, which is a separate step from the upload. You supply the ID to the `fileId(...)` method of `BetaManagedAgentsFileResourceParams`, either while creating the session or when adding a resource to a session that is already open.